**`schema_enforcement_failed` versus Amazon Bedrock's error**

`schema_enforcement_failed` is normally delivered as a stop reason in a 200 response, when structured output from a model later than Claude 5.5 misses its schema. Amazon Bedrock reports the same failure differently. There, the request returns a 400 error, or a stream ends with an error. With JSON outputs, the 400 error's text says "the response could not be completed to match the schema." The streaming error might not state the reason at all.